A two-hour sleep sits in the middle of a script that writes match reports for an amateur football league. Its author guessed that Claude would be done with the weekend's requests by then. Most weeks the wait is far too long, and once it was too short.

The Message Batches API, which handles many Messages requests asynchronously, lets the script ask instead of guessing. Polling means retrieving the batch repeatedly until its `processing_status` reads `ended`. In Python:

```python
import time
import anthropic

client = anthropic.Anthropic()
MESSAGE_BATCH_ID = "msgbatch_01HkcTjaV5uDC8jWR4ZsDV8d"

while True:
    message_batch = client.messages.batches.retrieve(MESSAGE_BATCH_ID)
    if message_batch.processing_status == "ended":
        break
    time.sleep(60)
print(message_batch)
```

Each pass fetches the current state, leaves the loop if processing has ended, and otherwise pauses before trying again. The 60-second pause is an example interval. Report publishing goes after the loop.